Why skip a sensible-looking tweak to a Claude app's prompt? If its effect is smaller than the score swing the eval shows by chance, the keep-or-revert decision after the run is mostly luck. Rounds of eval hill-climbing therefore go only to changes big enough for the eval to detect, no matter whether an analyzer subagent suggested them or they were written without one. Only a fix the user named explicitly bypasses this bar, with a note in the status message when a result within chance is expected. The threshold being compared against is the noise floor.